**The `client.beta.sessions` namespace: four operations in Python**

`client.beta.sessions` is where the Python SDK groups operations on existing Claude Managed Agents (beta) sessions. `retrieve` returns a session with its `.status`, `list` pages through sessions, `archive` blocks new events while preserving history, and `delete` removes a session permanently. The last two can't be applied to a `running` session. Here `session` and `agent` are existing objects, and the final two lines are alternatives:

```python
retrieved = client.beta.sessions.retrieve(session.id)
print(f"Status: {retrieved.status}")

first_page = client.beta.sessions.list(limit=1, agent_id=agent.id)

client.beta.sessions.archive(session.id)  # keeps the history
client.beta.sessions.delete(session.id)   # permanent
```